**Six caption angles, three asset types**

Product intro, social proof, offer urgency, education, brand story and lifestyle are the six caption angles used across the first six posts planned for the sample boutique Bloom & Thread. The education post, for instance, is "3 ways to style the linen midi". Format follows the channel: stories get a story asset, the Facebook feed gets landscape posts, and the Instagram feed gets square ones. This plan is the Stage 1 posting calendar in the worked example for canva-creator, a skill in Anthropic's small-business plugin.